A nightly cleanup job at an event ticketing company removes Claude's tools from the Slack channels of finished events. The developer wants each log line to prove what was removed.

The job detaches Claude Tag Bundles, named sets of access, by deleting Bundle targets, the individual attachments to a channel or workspace. In the Claude Tag API (beta, Claude Enterprise organizations only), the response confirms the deletion:

```json
{
  "type": "bundle_target_deleted",
  "bundle_target_id": "btgt_011CZkZpBv9yQd6wKhAr8MnU1CZkZwPd5fSj8tMxUr3ZcH",
  "id": "btgt_011CZkZpBv9yQd6wKhAr8MnU1CZkZwPd5fSj8tMxUr3ZcH"
}
```

The `type` is `bundle_target_deleted`, and both `bundle_target_id` and `id` hold the same `btgt_` ID. The Python SDK exposes it on the returned object:

```python
client = anthropic.Anthropic()

deleted_target = client.beta.organization.claude_tag.bundles.targets.delete(
    "btgt_011CZkZpBv9yQd6wKhAr8MnU1CZkZwPd5fSj8tMxUr3ZcH",
    bundle_id="capp_011CZkZjLP1cWxj5EtMmdgbq",
)

print(deleted_target.bundle_target_id)
```

Neither ID field is the Bundle's `capp_` ID, so the job logs that value from its own request.